A beta header on Claude Platform unlocks functionality that is not yet part of the standard API. Two kinds of things sit behind such headers: experimental features and new model capabilities. `managed-agents-2026-04-01` is an example; it is required for outcomes in Claude Managed Agents, where an agent iterates until its work meets a rubric. This Python SDK call supplies the header explicitly through the `beta` namespace while listing a session's files:

```python
files = client.beta.files.list(scope_id=session.id, betas=["managed-agents-2026-04-01"])
```